After asking for leveled versions of a history lesson, a middle school teacher notices that his plan and his students' worksheets arrive in two different formats, and he asks a colleague whether something went wrong.

That split is intended in Anthropic's `k12-lesson-differentiation` skill when it renders a lesson as Claude artifacts. Each tier worksheet is a page students write on, so the skill has Claude make it Design pages, which are fixed US-Letter pages on a Design canvas that print as laid out. The teacher plan is read by an adult, for whom exact format and style don't matter, so it becomes a Claude Doc.

One condition applies: the plan is a Claude Doc only when Claude Docs functionality is available. Without that functionality, the skill makes every document Design pages, his teacher plan included.